Each time the team's preferred Claude Code configuration changes, an operations lead posts the new version in a chat channel and asks developers to copy it. Some do and others forget. He wonders whether the configuration could come from an administrative place instead of a pinned message.

Server-managed settings are the Claude Code feature for him to look at. These settings come from the Claude admin console, so the console is where his attention should go. The AI-native SDLC playbook on Claude Academy counts server-managed settings among the controls that a platform team sets up. In its rough rollout order, they follow organization setup and the settings reference with its precedence rules, and they come before permissions and sandboxing. He can therefore review settings precedence first and then turn to the admin console.